**I'm new to this role and don't yet know what our executives usually ask the legal team. I think the Claude for Legal company profile lets me leave that open for now. Correct?**

Correct. In the Company Profile template shared by Anthropic's Claude for Legal plugins, the field "The question leadership always asks" can be marked as not known yet. It is one of three fields under the heading "Risk posture". The first is overall risk appetite, recorded as conservative, middle or aggressive. The second is "What keeps us up at night", which the template explains as the thing that would be a very bad day. The leadership question is the third.